Three jobs remain when the second Compose project of a Claude Enterprise MCP tunnel has passed all of its checks: stop the old tunnel client, remove the old project, and save the new project name in `.env`. Don't start them any earlier. In the same shell that set `OLD` (the original project) and `NEW` (its replacement), this chain does all three:

```bash
docker compose -p "${OLD:?}" stop tunnel-client && docker compose -p "${OLD:?}" down &&
  sed -i."${NEW:?}" '/^COMPOSE_PROJECT_NAME=/d' .env && rm ".env.$NEW" &&
  printf '\nCOMPOSE_PROJECT_NAME=%s\n' "$NEW" >> .env && unset OLD NEW
```

It is the closing step, "Stop the first project", of the no-gap change on Docker Compose.